Lawve AI is a plugin listed in the Claude marketplace on claude.com. Its listing carries the tagline "Discover expert-written skills for legal work". The plugin lets a user browse a curated library of legal AI skills, where each skill is a set of practitioner-authored instructions for one specific legal workflow. An "Add to Claude" link appears on the listing page.